A ferry operator's help desk runs Claude Opus 4.6 on Claude API version `2023-06-01` with `top_k` set to 40. When the developer adds `"thinking": {"type": "adaptive"}` for tricky rebooking cases, those requests return a 400 error.

On this version, four models have sampling rules that depend on thinking: Claude Opus 4.6, Sonnet 4.6, Opus 4.5 and Haiku 4.5.

| Thinking | `temperature` | `top_p` | `top_k` |
| --- | --- | --- | --- |
| On | Only 1 | 0.95–1 | Not accepted |
| Off | 0–1 | 0–1 | 0 or more |

Any other value returns a 400 error. The rebooking path has to drop `top_k`, while the path without thinking can keep it. In either mode, `temperature` and `top_p` can't appear in the same request.